The slack-gif-creator skill in Anthropic's anthropics/skills repository states what it offers and what it leaves out. It provides knowledge (Slack's requirements and animation concepts), utilities (GIFBuilder, validators and easing functions), and the flexibility to create animation logic with PIL primitives. It does not provide rigid animation templates or pre-made functions, a built-in library of pre-packaged graphics, or emoji font rendering, which it describes as unreliable across platforms.